A recipe-planning app needs to tell the model, on each request, a small fact that keeps changing, such as how many meals are left to plan. The developer asks where that line can go without paying to reprocess the whole conversation.

With prompt caching on the Claude API, the place is the end of the newest user turn, after the last cache breakpoint, which marks the end of a cached stretch of prompt. Everything before it stays identical and can be read from the cache. Anthropic compared two placements of a 25-token status line on a 20-issue triage job, using Claude Sonnet 5 and the 5-minute cache. At the end of the newest user turn, a run cost $0.59 USD. At the front of the system prompt, the same run cost $4.24 USD. A later re-run gave $0.61 and $4.28 USD.